Pagination in the Claude Platform Compliance API comes in two styles, and the endpoint decides which one applies.

| Endpoints | Request parameter | Value to copy |
| --- | --- | --- |
| Activity Feed, chats, chat messages | `after_id` or `before_id` | `first_id` or `last_id` of the previous page |
| Directory, project, and session endpoints | `page` | `next_page` of the previous response |

The `page` token is opaque and is passed back unchanged. The `after_id` and `before_id` cursors are likewise treated as opaque strings.